**Q: I've filled out enough intake forms in my career. If I say yes when `/demand-draft` in the claude-for-legal litigation-legal plugin offers to create a matter, how much do I have to enter again?**

Several fields arrive already filled in. When you accept the offer to create a tracked matter, the `/demand-draft` skill tells Claude to trigger `matter-intake`, the plugin's intake step for new matters, with fields pre-populated from the demand intake that the letter was drafted from. Those fields are:

- counterparty
- type
- jurisdiction
- `source: demand-letter`
- initial theory
- internal stakeholders

The `source: demand-letter` value marks the matter as having come from a demand letter. Your part is to review the pre-filled fields and confirm them.